**Q: What does the earnings-reviewer plugin compare a new quarter against?**

Its earnings-analysis skill, in Anthropic's financial-services repository, lists four reference materials. The prior quarter's results, taken from the earnings release about 90 days earlier, support quarter-over-quarter (QoQ) comparison. The same quarter of the prior year, 4 quarters ago, supports year-over-year (YoY) comparison. Prior estimates apply only if the company was previously covered; Claude takes them from the last earnings update or initiation report and checks what was estimated for this quarter's metrics. Consensus estimates complete the list, and they must date from before the earnings release because they feed the beat/miss analysis.